**Which IAM permission lets a workload request a token for the Claude API?**

*I'm writing the IAM policy for our ECS task so it can federate to the Claude API through STS. What action do I allow, and which role gets it?*

Allow `sts:GetWebIdentityToken`. For Workload Identity Federation (WIF) with STS tokens, the policy belongs on the IAM role that the workload runs as, whether that workload is a Lambda function, an EC2 instance, or an ECS task. In your case, attach it to the role your ECS task runs as. It grants permission to call the API that returns the AWS-signed identity token:

```json
{
  "Version": "2012-10-17",
  "Statement": [
    {
      "Effect": "Allow",
      "Action": ["sts:GetWebIdentityToken"],
      "Resource": "*"
    }
  ]
}
```